**Avoiding leftover commands when ending Claude Desktop's remote processes**

A command that Claude Code is running on a Linux or macOS remote machine can keep going if Claude Desktop's helper is stopped before Claude Code. When removing the programs that Desktop installed for SSH sessions, leave the helper for second. Claude Code goes first: `kill` each of its processes by PID, and repeat `pgrep -fl "$HOME/.claude/remote/"` until the list has no Claude Code process left. Only at that point should you `kill` the helper, whose processes are named `server`.